**Q: Checking my reading of root-cause-capa: a useful fix that doesn't tie back to the cause stays out of D5?**

Correct. In the root-cause-capa skill of the Claude for Manufacturing plugin, each action in D5 (Chosen corrective actions) of the 8D report must address D4, the root cause, specifically. Causes are written as chains of steps, and each corrective action names which link in that chain it breaks. An action that attaches to no link is an improvement rather than a corrective action. The skill says it is worth doing but belongs somewhere else, and warns that mixing the two is how a CAPA (corrective and preventive action) closes without fixing anything.